**Q: What's typically inside the deal prep brief Claude builds from CRM data?**

The brief (an artifact Claude creates after searching your connected CRM) can show patterns across comparable deals: sales cycle length, average discount, main objections and win rate by cycle length. In one illustrative healthcare example, wins averaged an 87-day cycle and a 12% discount, losses ran 110+ days with price as the primary objection, and deals reaching contract within 90 days had a 75% win rate against 33% for longer cycles. Alongside the patterns you get a deal-by-deal breakdown, the names of reps behind the wins so you can learn from them, and excerpts from CRM notes showing how buyer concerns, such as integration and timeline, surfaced.